**A colleague asked who switched on a federation rule for one of our workspaces, and when. I think the Anthropic Terraform provider tracks both of those on the resource. Is that so?**

Yes, with one condition on the "who". The `anthropic_federation_rule_workspace` resource, which enables a federation rule for a workspace, has two read-only String attributes for this. `created_at` records when the workspace was enabled for the rule. `created_by_actor_id` holds the tagged ID of the actor that enabled the workspace for the rule, in the form `user_...` or `svac_...`. The provider documents that second attribute with the qualifier "if known", so you can't count on an actor ID being there in every case.